Full removal of a Claude Enterprise MCP tunnel has two exceptions where a different procedure applies. When you suspect a compromise, follow the procedure for responding to a compromised MCP tunnel. When another cluster or host will keep serving the tunnel, use the procedure for removing one cluster or host. Full removal is permanent, so check both conditions first.